Priya maintains a small logistics dashboard written in TypeScript and has just cloned the Anthropic TypeScript SDK repository, anthropics/anthropic-sdk-typescript. She wants to read the part of the SDK that serves it as a whole. She keeps opening code tied to one particular API resource and backing out again, because that isn't what she is after.

The place for her to look is the `src/core` directory. In the Anthropic TypeScript SDK, `src/core` holds the modules that implement SDK functionality not specific to any one API resource, which matches what she wants to study. These modules are public ones. If Priya later has a question about the code for a single resource, `src/core` is the wrong starting point, since that directory is set aside for the non-resource-specific functionality.